**Q: Pile of user comments. How do I find what matters?**

Have Claude look for the patterns. Claude Academy includes a task called "Analyze patterns in user feedback," in which Claude finds recurring themes and pain points across the feedback.

The purpose is to separate meaningful patterns from noise. A complaint that keeps coming back across many comments is a theme or pain point worth your attention, and Claude's analysis helps distinguish it from the remarks that don't add up to anything. Give Claude the comments and ask which themes and pain points recur.